An IT administrator at a health plan has been asked to prepare an environment so that reviewers can try an automated authorization workflow. She needs a list of the outside data sources it must be connected to.

The `prior-auth-review-skill` in Anthropic's anthropics/healthcare repository requires three healthcare MCP connectors, each serving a different check. The CMS Coverage MCP Connector supplies Medicare coverage policies, namely NCDs and LCDs. The ICD-10 MCP Connector handles diagnosis code validation and lookup. The NPI MCP Connector verifies healthcare providers via NPPES.

All three are required, so a setup with only two is not enough to run a prior authorization review. For detailed tool usage, parameters and CMS web resources, SKILL.md points her to the prerequisites part of `references/01-intake-assessment.md`.